Chaining one tool into another, looping over items, or branching on a result would otherwise take a sequence of model round trips. When tools are exposed as Python functions that code can call, those patterns become everyday Python control flow. Claude's training on large amounts of code is the reason this form is effective. On the Claude API, the feature that presents tools this way is programmatic tool calling, which runs the code in a code execution container.